A market-research agent built on Claude got a new helper last sprint: an inexpensive model that gathers background notes and passes them to the strong model in charge. The developer expected savings, yet cost per report climbed.

This is cheap help used by addition, with the helper working next to a strong lead model. In measured comparisons on representative benchmark evals, that arrangement never paid, because a strong lead spends roughly an order of magnitude in its own tokens to consume cheap help. Low-priced tokens lower a bill by substitution, where the cheap model does the work and the strong model doesn't.

The useful experiment is to remove the pairing and ask whether the cheaper model can write the report by itself at acceptable quality. The developer runs that configuration on the app's own eval and compares score and cost with the incumbent.